A cloud engineer at a game studio copied a colleague's script for watching agent activity. The script points at `api.anthropic.com`, but her team's agents run through its AWS setup, and she needs the right address.

On Claude Platform on AWS, the beta Claude Managed Agents Stream Events endpoint, which returns a session's events as server-sent events, has its own hostname:

```
https://aws-external-anthropic.$AWS_REGION.api.aws/v1/sessions/$SESSION_ID/events/stream
```

The AWS region is part of that hostname, so she sets `AWS_REGION` before calling and fills `SESSION_ID` with the session's id. The path after the host, `/v1/sessions/$SESSION_ID/events/stream`, matches the one on the Claude API. Changing the URL is only part of the edit: the Claude Platform on AWS example also signs the request with AWS SigV4 in place of a bearer API key and sends an `anthropic-workspace-id` header.